A dashboard with On and Off columns for organization settings needs a third state, something like "not controllable by administrators". That state belongs to any setting for which no row arrives. Absence means either that the setting is unavailable to the organization or that Anthropic policy governs it, and it does not mean the setting is disabled. Which rows show up depends on the organization queried, so build this handling into anything that consumes Get effective organization settings in Anthropic's Compliance API.